A pull request for an animal shelter's adoption-profile writer changes its access rule to end in `my-service-account*`, because the pod name at the end of the service's identifier keeps changing. The reviewer spots a missing character.

The identifier is a SPIFFE ID from Idira Secure Workload Access, and the rule is a Workload Identity Federation rule for the Claude API. When `subject_prefix` ends in `*`, every workload whose SPIFFE ID starts with that prefix gets access. Without a slash, the proposed value would also admit `my-service-account-2`.

For an ID that ends with a pod or container name, replace only that part with `*` and keep the `/` in front of it:

```
spiffe://prod.example.com/k8s-nodegroup/ns/my-namespace/sa/my-service-account/*
```

Where no part of the ID changes, match the full SPIFFE ID with no `*`.